**Q: While writing policy fields for the OpenShell quickstart for Claude Managed Agents, I've been reading NVIDIA's online docs. Which version should I trust if they conflict with what I'm running?**

The quickstart in `anthropics/claude-quickstarts` is tested on OpenShell 0.1.2. NVIDIA's documentation under `latest` tracks the newest release, so the two can disagree, and when they do, use the tagged source. The policy pages as they were at 0.1.2 are in `docs/how-it-works/policies` at tag `v0.1.2` of the NVIDIA/OpenShell repository:

```
https://github.com/NVIDIA/OpenShell/tree/v0.1.2/docs/how-it-works/policies
```

The quickstart's guidance is to read the relevant page before writing a field, and to look fields up instead of guessing them.